A design director at a bank wants her team's mockups and brand libraries moved out of claude.ai/design before the site shuts. Her company is on Claude Enterprise with custom roles, and she asks the admin what has to be in place first.

Standalone Claude Design at claude.ai/design closes on December 14, 2026. When a project or design system moves from it to Claude, it becomes an artifact. For that reason, on Team and Enterprise plans, the admin must keep both Artifacts and Design systems on for the organization so users can move their projects and design systems. Both are in Organization settings > Artifacts, with Design systems under Templates.

Her company has one more requirement. On Enterprise plans with custom roles, each user's role needs Artifacts and Design systems too, so the admin checks every designer's role.